To show where each supplier stands on a sourcing event, seven columns are used: Supplier, Approval, Drafted, Sent (per buyer), Due, Response and Chased. An example row for a supplier with no reply yet reads:

```
| VEND-5141 Example Metalworks | not confirmed approved | 2026-10-14 | 2026-10-14 | 2026-10-28 | none | - |
```

Above that table sits a single event-level line carrying Trigger, Breaks, Due and Status. Line and table together form the per-event tracking entry kept under `## Sourcing events` by the supplier-quote-request skill in the Claude for Manufacturing plugin.